**Background compaction: beta everywhere, select models only**

Background compaction, also known as async compaction, asks Claude for a conversation summary while the conversation carries on with its full history, then swaps the returned block in. It belongs to the Messages API and has beta status on each platform that offers it. Support is limited to select models, and the selection varies by platform. The Claude API has the longest list at 18 models, and Microsoft Foundry (hosted on Azure) has the shortest at 7, so a model has to be checked against the platform in use.